The postmortem-report skill in the "Ship Your First Managed Agent" workshop tells the agent to be quick. The agent writes one script, runs it, and fixes it only if it errors. The PDF runs two to four pages, and the agent does not render it to images for inspection. On layout, the skill says to keep everything inside the page margins by wrapping the title and any long table cell instead of letting them run off the edge.